Two colleagues at a consulting firm use the same folder of Claude chats, which one of them set up and shared. The other would like to convert it to the newer style, where Claude runs the work in parallel threads, and cannot tell whether she is allowed to or required to.

The folder is a classic project, the name for the older kind of Claude project on Team and Enterprise plans. Upgrading a classic project to the redesigned kind is optional, so nothing forces a change. Only the member who created the project can upgrade it, which rules her out. Her colleague can't do it in this case either, because shared projects can't be upgraded, and neither can some others. A separate limit applies to whole organizations: those with custom data retention can't upgrade at launch.